A customer tells Aisha, a solo founder, that her bookkeeping agent gave a confusing answer yesterday. She can see the conversation's title in a list, but she needs to read what the customer asked and what the agent replied.

The TypeScript Agent SDK function `getSessionMessages()` reads user and assistant messages from a past session transcript, which is what she is missing.

```typescript
function getSessionMessages(
  sessionId: string,
  options?: GetSessionMessagesOptions
): Promise<SessionMessage[]>;
```

The first argument, `sessionId`, is required and is the session's UUID. Aisha can find it with `listSessions()`, the SDK function that lists past sessions along with their IDs. The options argument may be left out.

```typescript
import { getSessionMessages } from "@anthropic-ai/claude-agent-sdk";

const sessionId = "<UUID from listSessions()>";
const messages = await getSessionMessages(sessionId);
```

The promise resolves to an array of `SessionMessage` objects that she can loop through to review the exchange.